**Q: How do I get Claude Design to follow our brand guidelines?**

Import your company's design system into Claude Design. Anthropic describes this as the one setup step that makes every output follow the company's brand guidelines. In the description of its on-demand webinar "Getting Started with Claude Design", Anthropic calls the import "The one setup step that keeps every deck, doc, and graphic on brand, with no designer in the loop." Anthropic also names skipping this step as one of two things that hold most teams back, and how to do the import is one of the webinar's three topics.